**How long does the candidate get to accept, and how do they sign? Using the job-post-builder letter.**

The Acceptance section of the offer letter template, in the job-post-builder skill of Anthropic's Small Business plugin, asks the candidate to sign and return the letter by a deadline held in the field `<OFFER EXPIRATION DATE>`. According to the template's field reference, that date is typically 3–5 business days from sending.

For signing through DocuSign, the same section includes this placeholder:

```
[DOCUSIGN ENVELOPE LINK — paste here before sending]
```

The order of steps is to upload the .docx file to DocuSign first, then paste the envelope link into the placeholder, and only then send the letter.